**Claim a domain in Claude for Government**

**Claim a domain** is the field on the Claude for Government Identity and access page for adding an email domain. A tenant administrator enters the domain, clicks **Claim**, publishes the DNS TXT record shown on that domain, and clicks **Verify now** once the record is live. Domains that Anthropic registered for the agency during onboarding are already verified. Administrators should verify the domain of their own email address first, or they can lose access. If the agency doesn't own that domain, they should contact their Anthropic representative before verifying any domain.